**Q: I'm new to this plugin and trying to see why there are separate stages. If stage 1 of the Claude Security plugin's attack-surface analysis already gates things, what does stage 2 give me that the others don't?**

Stage 2, the Early Reachability Audit, is the only attack-surface-analysis stage in the Claude Security plugin that covers code that is used, intended and cannot be gated. Credential parsing is a typical case: identity cannot be checked without parsing the credential, so that parser has to run before authentication. Stage 1 gates what default functionality does not use, which doesn't apply to code like this. Such code can only be audited, and the audit's position is that it deserves scrutiny in proportion to its exposure. The ranked inventory from stage 2 shows where that effort goes first.